A payroll software firm wants a beta on Claude Platform on AWS for an internal test-case generator. A colleague offers a shortcut: have the account manager mark the existing organization as holding no health data. The firm has two older arrangements with Anthropic, one a health-data contract and one about keeping no data.

The shortcut should be refused. The contract is a Business Associate Agreement (BAA), which on its own doesn't keep a company from using Enterprise Frontier Safeguards (EFS, in beta) on Claude Platform on AWS. Combined with Legacy Zero Data Retention (ZDR), though, it changes the route: the company should use EFS in a new organization. It shouldn't confirm that its current organization is free of protected health information (PHI), either in the Verification Portal or through its account team. EFS isn't covered under the BAA, so no PHI goes to an EFS workspace.